An analyst at a policy institute has relied for years on IHME's GBD Compare and Results Tool. A colleague suggests using Claude for health data questions, and she wonders whether she is being asked to give up the tools she knows. The listing for the IHME GBD connector says she is not. It presents the connector as "a fast, conversational front-end for exploring GBD data," where GBD is the Global Burden of Disease study of the Institute for Health Metrics and Evaluation (IHME). According to the listing, the connector complements GBD Compare and the Results Tool rather than replacing them. The analyst can ask Claude quick exploratory questions in conversation through the connector and keep using IHME's own two tools alongside it.